Setting up an offering data room in Juniper Square from a general partner's (GP's) own files involves getting the deal terms from the private placement memorandum (PPM) or teaser, laying out folders, and uploading every file with its NDA, watermark and download settings. The Juniper Square plugin for Claude has a skill for these steps, which can also add to an existing room: data-room-builder.